A developer who looks for a way to delete a Managed Agents agent in the Anthropic Rust SDK will not find one, because the beta agents resource lacks a `delete` method, unlike the beta sessions and environments resources. What it offers is archiving: a request to `POST /v1/agents/{agent_id}/archive` that yields a `BetaManagedAgentsAgent`. The call for this is `client.beta().agents().archive`, with an `AgentArchiveParams` argument.

```rust
// archive_params is an AgentArchiveParams
client.beta().agents().archive(archive_params).await
```